**So I'm sketching an embedded Zoom meeting, and I keep seeing webhooks and RTMS mentioned. Will the meeting-app skill in the Zoom plugin for Claude put those into my plan automatically?**

It is instructed not to. The `/build-zoom-meeting-app` skill, in the partner-built Zoom plugin in the anthropics/knowledge-work-plugins repository, tells Claude to add Zoom webhooks or RTMS only when the use case explicitly needs them. That instruction is the fifth and last step of the skill's workflow, so it comes after confirming the kind of session, routing to the Meeting SDK, pulling in platform references and deciding on the REST API. Both webhooks and RTMS appear among the skill's primary references, and an explicit need is the condition for using them.